An online bookshop runs its catalog-cleanup agent on its own servers, and every deploy force-kills the containers to save time. Afterward, sessions that were mid-run never get shut down properly. The shop uses Claude Managed Agents (beta) with self-hosted workers, the processes on your own hosts that claim sessions and run their tool calls.

The difference that matters is canceling versus killing. A worker that is canceled while a session runs shuts that session down before it exits, just as it does when asked to stop that session through `POST /v1/environments/{environment_id}/work/{work_id}/stop`. A killed process runs no teardown at all.

The deploy script should therefore make sure SIGTERM and SIGINT cancel the worker, send SIGTERM, and allow time for the worker to finish before any hard kill arrives.